Explanatory text can be added at two levels of a schema for Claude structured outputs in Java: the object and its individual properties. The Claude Java SDK takes that text from Jackson annotations in the `com.fasterxml.jackson.annotation` package. A sentence about a single field or getter goes in `@JsonPropertyDescription`, and a sentence about the entire class goes in `@JsonClassDescription`.

```java
import com.fasterxml.jackson.annotation.JsonClassDescription;
import com.fasterxml.jackson.annotation.JsonPropertyDescription;

@JsonClassDescription("One mountain and its measurements")
static class Mountain {
    @JsonPropertyDescription("The height above sea level in meters")
    public int height;

    public String name;
}
```